The Claude Platform on AWS gateway calls AWS STS as the requesting principal to get a JWT, which it forwards to Anthropic. For that reason every principal needs permission for `sts:GetWebIdentityToken` and `sts:TagGetWebIdentityToken`, whether it authenticates with SigV4 or with an API key. Lacking either one produces a 403 `permission_error`, and the error message names the denied action. Granting the `aws-external-anthropic` actions does not prevent this failure.